An operations engineer runs a long-lived triage agent built on the Agent SDK, plus some scheduled `claude -p` jobs. The file that records the agent's conversation keeps getting bigger, and he has considered trimming it with a cron script.

Claude Code provides an environment variable for this: `CLAUDE_CODE_TRANSCRIPT_LOCAL_GC` limits how large the transcript file of a `-p` session or an Agent SDK session grows. A transcript is the JSONL file in which a session is saved, and `-p` is the flag for non-interactive runs. He sets the variable in the environment of the agent and of the jobs.

His cron idea would have been fragile, because the transcript entry format is internal to Claude Code and changes between versions. The variable addresses file size. Age is a separate matter, controlled by `cleanupPeriodDays` in `settings.json`, which changes the 30-day retention.